**Which Salesforce company builds workplace AI on the Claude Platform**

To change how teams communicate and access knowledge, one large North American software company chose Anthropic as a key AI collaborator. Its AI features run on Claude models, and the product named in Anthropic's customer case study is the Claude Platform. The case study describes this company as "the agentic work operating system." The company is Slack, which is part of Salesforce.